A `defaultMode` value other than `auto` in `~/.claude/settings.json` stays in force in Claude Code: as long as no other settings file sets `defaultMode`, your sessions continue to start in that permission mode. Claude Code asks one time whether to change the setting to auto mode. That question goes to Pro, Max, Ultra, and Team plans and to sessions that don't fetch feature flags, and it appears in the terminal or the VS Code extension. Declining leaves the setting unchanged.